With `docker-compose.yaml` open in an editor, a developer at a tattoo-studio booking app is hunting for the place to change where the containers come from. The app's server should pull Claude's connector images from the team's own registry.

On Docker Compose, the Claude Enterprise MCP tunnel stack takes this setting from `.env`. Two variables point the deployment at your copies: `PROXY_IMAGE` and `TUNNEL_CLIENT_IMAGE`. Set both.

That edit is the last of three steps. First, verify the release at the public addresses. Second, copy it to your registry by digest with a tool that preserves the digest, such as `crane copy`. Only then set the two variables. Whenever you upgrade the stack, copy the new images to your registry ahead of time. Helm deployments use chart values for this job, not `.env`.